pdfplumber, a library for PDF processing, appears in the concise example for Agent Skill writing. The whole section costs approximately 50 tokens:

````markdown
## Extract PDF text

Use pdfplumber for text extraction:

```python
import pdfplumber

with pdfplumber.open("file.pdf") as pdf:
    text = pdf.pages[0].extract_text()
```
````

A verbose counterpart that describes PDFs, the choice of library and installation with pip takes approximately 150 tokens. The short form relies on Claude already knowing about PDFs and how libraries work.